**Q: If I upload our company glossary and background documents to a Claude project, do I have to tell Claude to look at them each time I ask something?**

No reminder is needed. Documents you upload to a Claude project become its project knowledge, and Claude automatically considers that knowledge alongside your prompt every time you chat inside that project. You also don't need to upload the same files again for each new conversation. With the glossary and background material in place, Claude can give project-specific answers that align with your team's goals, terminology and background. Start the chat within the project where the documents are stored, because each project has its own knowledge base.